**New to this report. A DeFi token row has a purple badge and no match result. I take that to mean TRES had nothing to compare it with?**

That's right. The `tres-asset-balance-validation` skill in the TRES Finance plugin for Claude Code assigns `position` status, shown as a purple badge, when no TRES data exists for a position token. To pair DeBank protocol positions with TRES positions, the skill uses a protocol name match (case-insensitive, on the first word) and token symbol overlap between children, the tokens that make up a position. When TRES data does exist, it compares the amounts, computes a delta % and assigns match, minor or major status.